Whose quota, billing and rate limits apply to an access token minted through Workload Identity Federation on Claude Platform? They belong to the workspace that the federation rule names, provided that two conditions hold: the workspace sits in the rule's own organization, and the target service account is a member of it. The field that holds this `wrkspc_...` ID is `workspace_id`. It is mandatory at creation time unless the rule is switched on organization-wide with `applies_to_all_workspaces` set to `true`.